Picture an inventory assistant built on Claude that checks several records before answering. Its designer wants users to see a status line between those tool calls, but none of Claude's reasoning. Showing interleaved thinking, the reasoning that occurs after tool results, would not meet that goal. The Claude Platform feature to use in this case is progress updates.